Holding the right IAM role and credentials isn't enough to start calling Claude Models on Google Cloud (Anthropic managed). The account side has to be ready too: the subscription on your Google Cloud project must be active, and setup of its Anthropic organization must be finished. Next, collect the two identifiers that say where requests go, which are your project ID and your workspace ID. One more item applies when you develop locally, and it's a tool to install on your machine: the gcloud CLI.